**Q: New to Zoom bots here. When somebody types a slash command at my bot, where do I find what they actually typed?**

In the Zoom plugin's Team Chat chatbot example, the text is in the payload's `cmd` field. A slash command or a direct message to the bot arrives as a `bot_notification` webhook event, and the example's `handleBotNotification` function reads four fields from its payload: `toJid`, `cmd`, `accountId` and `userName`.

```javascript
const { toJid, cmd, accountId, userName } = payload;

console.log(`${userName} sent: ${cmd}`);
```

The example uses `userName` for the log line and inspects `cmd` to choose a reply. It passes `toJid` and `accountId` to its sending helpers, as in `sendTextMessage(toJid, accountId, 'Pong! 🏓')`, to deliver that reply.